A product manager at a fitness app company asks whether the team's agent can repeat its work on a regular timetable, and which ways of describing that timetable the engineers can choose from.

In the Claude API's beta Deployments API for Managed Agents, a recurring schedule is represented by two types. `BetaManagedAgentsSchedule` is a recurring schedule with computed runtime timestamps, and `BetaManagedAgentsScheduleParams` is its params type, a recurring schedule as well. Both are discriminated unions, meaning types whose value is one of a set of labeled variants. Currently only one variant is supported: cron.

The engineers therefore tell her that the timetable has to be written as a cron schedule, since no other kind of schedule is supported in either type at present.